A client that isn't sure whether its conclusion on a compliance review case reached Anthropic can repeat the request without harm. When the case is already closed with a response whose field values are the same, in any list order, the Claude API answers 200 and leaves everything as it was. A repeat can't revise the conclusion, since only the first response counts. This retry behavior belongs to the beta Respond to Review Case endpoint, `POST /v1/compliance/review/cases/{case_id}/respond`, which answers cases about messages that Anthropic flagged for the organization.